`invalid_request_error` (status `400`) and `authentication_error` (status `401`) send you to different places when a Workload Identity Federation (WIF) token exchange fails on Claude Platform. WIF trades an identity provider's JWT for a short-lived Anthropic token at `POST /v1/oauth/token`. With the `400`, the response message itself names the problem. With the `401`, the message is only `Authentication failed`, and the deny reason is recorded in the authentication history of the Claude Console at `https://platform.claude.com/keys/workload-identity?tab=history`.